After a customer deploys the CloudFormation file for its own Amazon S3 bucket under Claude Platform's Enterprise Frontier Safeguards (EFS), the stack reports which bucket it made, where it sits, what encrypts it and which file version ran. The bucket appears as `BucketName`. The bucket and its KMS key share one region, given as `BucketRegion`. The encrypting KMS key appears as `KeyArn`, and the file version, `"2"`, appears as `TemplateVersion`. The file to deploy has to come from the **Connect storage** dialog box, because Anthropic's published copy exists only so that the template can be reviewed.